`sessions/create` and `sessions/delete` were two dedicated RPCs (remote procedure calls) in the original form of SEP-2575, "Make MCP Stateless", a Model Context Protocol (MCP) proposal created on 2025-06-18 that reached Final status. They were meant to manage the lifecycle of a logical session. The accepted design leaves session management to a separate proposal, SEP-2567, which proposes removing sessions entirely and replacing them with explicit state handles. That direction matches the sessions-vs-sessionless decision made by the MCP Core Maintainers. As a Final SEP, the text is a historical record, and the current MCP specification holds the authoritative requirements.